A developer already signed in through the `ant` CLI can test structured outputs over cURL with that sign-in. Requests go to `https://api.anthropic.com/v1/messages` with the three headers below. Holders of a Developer API key may send the key where the token would go, while CI jobs and other workloads take a token from Workload Identity Federation. The sign-in's access token comes from `ant auth print-credentials --access-token`.

```bash
-H "Authorization: Bearer $(ant auth print-credentials --access-token)"
-H "anthropic-version: 2026-10-21"
-H "content-type: application/json"
```